Before launching an onboarding assistant for a hotel's new front-desk staff, a developer has loaded check-in and key-card procedures into the prompt for Claude. No real questions exist yet, and he wants to see whether Claude uses the procedures and the required layout properly.

The prompt itself can request a trial run. After the knowledge base (the fixed set of entries supplied in the prompt) and the response format, it asks Claude to invent questions and answer them. Anthropic's IT support example words it this way:

```text
Write some test questions for yourself and answer them using the knowledge base, just to make sure you understand how to use the knowledge base properly.
```

In that example, Claude's sample reply posed a forgotten-password question and a working-from-home question, then answered each in the required `<response>` format, naming the matching entry. The developer can read the hotel version's output for the same things.